**Q: I'm new to the Zoom Meeting SDK on Windows. Where do I get the object that controls recording, and do I need anything else at setup?**

You get it from the meeting service. The local recording example in the partner-built Zoom plugin (in the anthropics/knowledge-work-plugins repository) does this in a function called `initializeRecording`. It asks the `IMeetingService` for an `IMeetingRecordingController`, and if the pointer is null it prints an error and returns. It also fetches the `IMeetingParticipantsController`, which the example needs for permission checks.

```cpp
void initializeRecording(IMeetingService* meetingService) {
    g_recordController = meetingService->GetMeetingRecordingController();
    if (!g_recordController) {
        std::cerr << "Failed to get recording controller" << std::endl;
        return;
    }

    g_participantsController = meetingService->GetMeetingParticipantsController();
    // event listener setup follows
}
```

Both controllers are kept in global pointers, `g_recordController` and `g_participantsController`, that start as `nullptr`.